**So is the idea behind Pendo's Novus that teams keep shipping at full speed and problems get caught afterwards, rather than adding a gate before release?**

Yes, that matches how Zain Lakhani, Pendo's Chief AI Officer, described it. He said product managers are becoming developers, and developers using AI coding tools are juggling as many as four tickets at once, so a lot of code reaches production without the user acceptance testing it would have received before. In his words, "The velocity is there, but the feedback loop isn't keeping up." Novus, Pendo's product that detects and fixes usability issues, is its answer. Lakhani said the approach isn't to slow anyone down. It is to keep going fast, see how users are responding, and try to optimize within minutes.